A finance director at a growing nonprofit is drafting a sign-off policy and wants a starting point for one-off entries that staff key in by hand. Who should approve a $30,000 entry, and who should approve a $400,000 one?

Anthropic's finance plugin includes a skill called journal-entry-prep, whose typical approval matrix tiers non-recurring or manual journal entries by amount. Entries under $50K go to the accounting manager. Entries from $50K to $250K go to the controller. Entries over $250K go to the CFO or VP Finance. Under that matrix, the director's $30,000 example lands with the accounting manager and the $400,000 one with the CFO or VP Finance. The skill presents these figures as typical and says thresholds should be set on the organization's own materiality and risk tolerance, so the nonprofit may choose different cutoffs.